# A Pairing Session on an Agent Definition

Two engineers are writing Go setup code for a Claude Managed Agents (beta) assistant that works with GitHub's MCP server, an external tool provider reached by URL.

**Priya:** I have the name filled in. Which field takes the model?

**Tom:** `Model`, in the same `anthropic.BetaAgentNewParams` struct. It wants an `anthropic.BetaManagedAgentsModelConfigParams` value with the model in `ID`.

```go
agent, err := client.Beta.Agents.New(ctx, anthropic.BetaAgentNewParams{
    Name:  "GitHub Assistant",
    Model: anthropic.BetaManagedAgentsModelConfigParams{ID: "claude-opus-5-6"},
    MCPServers: []anthropic.BetaManagedAgentsURLMCPServerParams{{
        Name: "github",
        URL:  "https://api.githubcopilot.com/mcp/",
    }},
    Tools: tools, // []anthropic.BetaAgentNewParamsToolUnion
})
```

**Priya:** The server entry is just a label and an address. I was about to add our token.

**Tom:** Leave it out. The agent declares the server without authentication. Credentials live in a vault, which stores them separately, and each session attaches the vault when it starts.

**Priya:** So `MCPServers` stays free of secrets, even with more servers?

**Tom:** Yes. It is a slice, and each entry gives a `Name` and a `URL`.

**Priya:** Next question. We include the agent toolset, but I want its web tools off.

**Tom:** Use `Configs` on `anthropic.BetaManagedAgentsAgentToolset20260401Params`. It takes one entry per tool, and each one sets `Enabled` to false:

```go
Configs: []anthropic.BetaManagedAgentsAgentToolConfigParamsUnion{
    {OfWebFetch: &anthropic.BetaManagedAgentsWebFetchToolConfigParams{Enabled: anthropic.Bool(false)}},
    {OfWebSearch: &anthropic.BetaManagedAgentsWebSearchToolConfigParams{Enabled: anthropic.Bool(false)}},
},
```

**Priya:** And if one session needs another model?

**Tom:** The model and tools belong to the agent, but a session can override them for itself alone with the `agent_with_overrides` form of `agent`.